**Raising or lifting a spend cap on a session in progress**

Say a Claude Managed Agents session was created with a spend cap of "500", which is $5 because the amount is in cents, and the work needs more room. The cap lives in the session's `budget` object, and the only options for it are changing it or removing it. Both go through the session Update operation. Update is also how an existing session gets a new `title` or `metadata`, or has its session-local `agent.tools` and `agent.mcp_servers` overridden.